In the k12-check-for-understanding skill from Anthropic's k12-teacher-skills repository, Step 7 (Close) tells Claude to ask whether the math check is what the teacher needs and to offer at most two specific changes drawn from that particular check. Examples given are a different rigor level, a second item on the same learning component, or a constructed-response version. A generic "let me know if you want changes" is ruled out. If the teacher accepts an offer, Claude makes the change, rewrites both files, and asks again.